`config.runningContext` tells a Zoom App which instance it is in the Zoom plugin's "App Instance Communication" example. `config` is the object returned by `zoomSdk.config()`, and that call adds `'getRunningContext'` to the capabilities list. The value is compared with `'inMainClient'` for the main client instance or `'inMeeting'` for the meeting instance.

```javascript
const config = await zoomSdk.config({
  capabilities: ['connect', 'postMessage', 'onConnect', 'onMessage', 'getRunningContext'],
  version: '0.16'
});

if (config.runningContext === 'inMainClient') {
  await zoomSdk.connect();
}
```